To find out whether Claude has its chart-drawing tool in your Claude Code session, check for the mod that supplies it. Mods are plugins whose event handlers run inside Claude Code, and some of Claude Code's own features are built that way. Run `/plugin` at the prompt and choose the tab by version: **Built-in** on v2.1.333 and later, **Installed** on anything earlier. The entry you want is `cc-plugin-easel`, the charts mod. An empty search result is a reason to check the mod's requirements, such as sign-in, version and platform.